Up to four minutes is how long a Claude Desktop turn on an SSH host or in WSL can wait for the user to sign in with an identity provider. Signing in at launch also reconnects work that was left running on SSH hosts, and the notice at the window's bottom remains until sign-in is done. These changes came to third-party (3P) deployments on 2026-12-01 in v18.19841.1, as improvements to sign-ins that can't renew themselves.